For a log-analysis tool, a developer wants a first agent that can run shell commands straight away, with no pause for her approval at each step. She is trying self-hosted Claude Managed Agents on the Docker Compose stack.

The starter agent file already behaves that way. It lists `agent_toolset_20260401` under `tools`, gives the agent the built-in tools, and lets it run them without asking her first:

```markdown
---
name: Quickstart agent
model: claude-opus-5-6
tools:
  - type: agent_toolset_20260401
---

You are a helpful assistant.
```

She saves it as `quickstart-agent.md` and creates the agent with the `ant` CLI: `ant apply --yes quickstart-agent.md`. Since tools will run unprompted, the choice of machine matters. The Compose stack is for development, and agent tools run in containers on the Docker host, so that host should hold nothing she needs to protect.